Kenji runs several Claude Code sessions at once and notices that some turns end partway through. He wants a log that tells him whether he halted the turn himself or something else did.

Claude Code 2.1.335 added a hook event for this case, named `Interrupt`. A hook is code that Claude Code runs when a given event occurs. The `Interrupt` event fires when a turn is interrupted, and it reports the cause as one of three parties: a person, another session, or the system.

By attaching a hook to `Interrupt`, Kenji can write an entry each time a turn is cut short and record which of those three stopped it. His log can then separate his own interruptions from the ones that came from a different session or from the system.